**What shared services does the MCP project run for planning and votes, and does the infra group own them?**

The Model Context Protocol (MCP) project has three shared services named in the Infrastructure Working Group's charter:

- Planning, at https://plan.modelcontextprotocol.io
- Voting, at https://voting.modelcontextprotocol.io
- Meetings, at https://meet.modelcontextprotocol.io

Improving them is in the group's scope, but it does that work together with the services' current owners. It doesn't take them over: any change to an existing setup or to its ownership should be agreed with the owners. For the voting service, the group works on the tool, while setting the voting rules is outside its scope.